Proposals, proposal comparison, tenants, pending tasks and object details are covered by five tool names in a commercial leasing plugin for Claude. The first two below are the proposal tools, followed by one tool for each remaining subject:

```
dm_proposals_get_proposals
dm_proposals_get_proposal_comparison
dm_tenant_get_tenants
dm_pendingtask_get_pending_tasks
dm_object_get_object_detail
```

The plugin that includes them is Yardi Deal Manager, found in the Claude marketplace.